Suppose a backend service starts a Claude Managed Agents session and only needs to know about the big moments, such as the session pausing or terminating. Repeatedly checking the session is unnecessary, and the moment-by-moment detail of the SSE event stream, where most live interaction takes place, is more than this service needs. Subscribing to webhooks fits the case: they report major state changes as notifications. Developers on the Claude API or Claude Platform on AWS can use them in beta, under `managed-agents-2026-04-01`.